**Huge monorepo, and our git server takes ages to prepare the pack. How long will a Claude Code self-hosted runner wait for the first data?**

Up to 10 minutes per attempt by default, as long as the git server's own progress numbers keep rising. The environment-only setting `CLAUDE_RUNNER_FETCH_SERVER_PROGRESS_CAP_MS` controls this, defaults to `600000` milliseconds, and requires Claude Code v2.1.295 or later.

`0` or `off` turns the wait off, so such a fetch is cut off after two minutes without data. Any other whole number is clamped to between `120000` and `1800000`, which is 2 to 30 minutes. For the longest wait:

```
CLAUDE_RUNNER_FETCH_SERVER_PROGRESS_CAP_MS=1800000
```

Self-hosted environments are in public beta on Team and Enterprise plans.